**Claude Haiku 5.5 rate card: prompts over 100,000 tokens**

Claude Haiku 5.5's upper price tier takes effect when a prompt is longer than 100,000 tokens. Per million tokens, it charges:

- Input: $0.50
- Output: $2.50
- 5-minute prompt cache write: $0.625
- 1-hour prompt cache write: $1
- Prompt cache read: $0.05

Prompts of up to 100,000 tokens fall under a separate, cheaper tier and do not pay these rates.